# Channel target or workspace target: a comparison

In the Anthropic Terraform provider, a Bundle Target is the attachment of one Bundle to one place in Slack, and it is managed through the `anthropic_beta_claude_tag_bundle_target` resource. The place is either a Slack channel or a Slack workspace. Those are the two kinds documented, and the resource's description says that further types of target can be added.

Each kind has its own argument for naming the destination.

| | Channel | Workspace |
|---|---|---|
| Argument | `slack_channel_id` | `slack_workspace_id` |
| Data type | String | String |
| Listed in the schema as | Optional | Optional |
| Prefix | `slch_` | `slws_` |
| Effect of changing it | Destroys and re-creates the resource | Destroys and re-creates the resource |

**Where they differ.** Apart from the prefix, the channel argument carries a caution of its own. Its value is the `id` of the channel object, which is a different thing from the `channel_id` that Slack uses. The workspace argument is described as the identifier of the Slack workspace that the Bundle is attached to.

**Where they match.** Neither argument supports an in-place update, so moving a Bundle from one channel to another, or from one workspace to another, makes Terraform replace the resource.

Both kinds also follow the same rule for the Bundle Target's own `id`, which begins with `btgt_`. No two Bundle Targets share one. The same Bundle paired with the same target always yields the same `id`, and this holds after a detach and a new attach. A Bundle that is detached from a workspace and later attached to that workspace again therefore gets its earlier `btgt_` identifier back.